Effort reduction on the executor, the smaller model that runs the loop in a Claude advisor pairing, is a risky way to save money. Anthropic measured one such pairing on SWE-bench Pro with earlier models. At default effort the executor consulted its advisor on most tasks, but at lower effort it consulted on few. The pairing then scored below the same executor running alone at its default effort.